**Submit for review under Connectors during an app's review**

**Submit for review**, found under **Connectors** on the **Settings** tab of a sign-in-with-Claude OAuth app (beta), might be available while the app itself is in review. Used from your default workspace in the Claude Console, it adds connectors to that same review, taking the place of including them at publish time. Check each connector's status afterward, since Anthropic can approve the app without approving a connector.